**Design note: federation issuers for several Idira SWA trust domains**

Our workloads authenticate to the Claude API by exchanging JWT-SVIDs, short-lived JWTs from Idira Secure Workload Access (SWA), through Workload Identity Federation. A federation issuer is the record that tells Anthropic which issuer URL to trust. This note covers how we register issuers for two SWA trust domains.

*One issuer per trust domain.* Every trust domain has an issuer URL and signing keys of its own, so two domains require two federation issuers.

*Key source.* `discovery` mode works only with a public issuer. For a domain whose issuer Anthropic can't reach, we supply the public keys through a different JWKS (JSON Web Key Set) source mode.

*Which URL to register.* The workloads run on Kubernetes, but the issuer attached to each rule must hold the SWA issuer URL, not the cluster's. That is the first check if an exchange fails with `jwt_kid_not_in_jwks`. When the URL proves correct, we turn to key rotation and caching.

*Token lifetime.* A JWT-SVID's lifetime, `exp - iat`, has to be 3600 seconds or less unless the issuer's maximum has been raised. Should `jwt_lifetime_too_long` appear, we either reduce `jwt.token_ttl` on the trust domain or increase the issuer's maximum lifetime in the Claude Console.

*Acceptance check.* For each domain, a sample token must have `iss` equal to the registered issuer URL, `sub` equal to the SPIFFE ID the rule matches, and `aud` containing `https://api.anthropic.com`. A token lacking that audience is requested again with it.